**Timeline: agentic coding from 2025 to 2026, as Anthropic described it**

This timeline follows Anthropic's account of agentic coding, the practice of having AI agents write code while engineers coordinate them.

**2025.** By Anthropic's account, this was the year engineering teams found that AI could take on whole implementation workflows. The examples it listed were writing tests, debugging failures and navigating complex codebases.

**January 21, 2026.** Anthropic published "Eight trends defining how software gets built in 2026," the article that introduced its 2026 Agentic Coding Trends Report. The report set out eight trends that Anthropic predicted would define agentic coding over the year. Among the customer results in the article was Zapier's: the company had reached 89% AI adoption across its entire organization and had deployed 800+ agents internally.

**2026, as predicted in January.** Anthropic expected the capabilities discovered in 2025 to expand significantly. It advised organizations setting their 2026 priorities that four areas needed immediate attention. The first was to master multi-agent coordination. The second was to scale human-agent oversight by means of AI-automated review. The third was to extend agentic coding beyond engineering teams, and the fourth was to embed security architecture from the earliest stages.